What happens when the closing answer of a Claude tool conversation runs out of room and contains only text? The beta tool runner in `@anthropic-ai/sdk` for TypeScript finishes its loop and hands back the shortened text as the final message. This applies only to turns without a `tool_use` block, since a cut-off tool call must be stopped before it runs. The sign that the text is incomplete is the `stop_reason` value `max_tokens`.

```typescript
const message = await messageStream.finalMessage();
if (message.stop_reason === "max_tokens") console.log("answer was truncated");
```